Lucia develops a study aid for a museum's education team. Her wish list is mixed: have Claude look at photos of exhibits, point to the passages behind its answers, reason longer on hard questions, and handle a long catalogue that is sent with every request.

One module of the Claude Academy course "Claude on Google Cloud" gathers these topics: "Features of Claude". It has lessons on extended thinking, image support and citations, which line up with the harder questions, the photos and the passage references. Prompt caching gets three lessons: "Prompt caching", "Rules of prompt caching" and "Prompt caching in action". Those three are the ones to take for the repeated catalogue. The course covers Claude through Google Cloud's Vertex AI, and this module closes with a quiz on features of Claude.